The datapack-builder skill in the investment-banking plugin of Anthropic's financial-services GitHub repository sets number conventions in its final delivery checklist for data packs, which are standardized Excel workbooks. Years display without commas: 2020, 2021, 2022. Financial data carries $ signs, as in $50.0 and $125.5. Operational metrics carry no $ signs, as in 100 stores and 250 employees. Percentages display as 15.0% or 25.5%, and negatives go in parentheses, $(15.0) rather than -$15.0.